**Before and after: three changes reported in Anthropic's Shopify case study**

Anthropic's customer case study on Shopify describes three shifts. Two involve Sidekick, Shopify's Claude-powered commerce assistant for merchants, and one involves Claude Code, which Shopify's employees used.

**1. Analyzing store data**
*Before:* Many merchants had to learn ShopifyQL, Shopify's query language, and get deep into it to reach the insights they needed, according to Andrew McNamara, Shopify's Vice-President & Head of Machine Learning. The case study treats this as a barrier to data-driven decisions, and one that Sidekick was meant to address.
*After:* With Sidekick, complex data analysis that once demanded technical training took place through natural conversation.

**2. Reaching a first sale**
*Before:* The case study's point of comparison for new entrepreneurs is a period of weeks.
*After:* New entrepreneurs using Sidekick could achieve their first sales in days.

**3. Building internal tools**
*Before:* Applications took days to create, and professional interfaces and workflows required specialized expertise.
*After:* Engineers and non-engineers alike used Claude Code to build and deploy internal tools, creating applications in minutes. Employees who weren't front-end developers could produce those interfaces and workflows themselves.

The first and third changes share a pattern. In each, a task that depended on a particular technical skill, query writing for merchants and front-end development for staff, was reported as open to people without that skill.